`desktopMcpServersListScope`, the managed key that chooses where Claude Desktop (v6.28899.2 or later) applies your MCP server lists, has a placement rule. Put it in every managed source that contains your `allowedMcpServers` or `deniedMcpServers` lists, and give it the same value each time. A Claude apps gateway policy is the exception and does not get the key. Do not set it in any other place.